**Q: TopCounsel plugin for Claude: which tools?**

The Claude marketplace listing for TopCounsel by The L Suite names one tool, `find_outside_counsel`. It is the only entry under the listing's Tools heading. The name matches the plugin's stated job, which is to help a user find the right outside counsel, meaning external lawyers hired by a company, for a specific matter. TopCounsel bases its recommendations on insights and rankings from The L Suite, which describes itself as the leading community of 5000+ in-house counsel.